The docstring rules in the `CLAUDE.md` file of anthropic-sdk-python ask for plain, complete sentences. An attribute whose use isn't obvious, such as a lock or a completion flag, gets a short `"""` docstring under it saying what it is for. Constructor arguments are documented in the `__init__` docstring, even when that repeats the class docstring, so that IDEs show them. An attribute docstring from the guide looks like this:

```python
retry_on: tuple[type[Exception], ...] = TRANSIENT_ERRORS
"""Errors worth retrying. Anything else is raised on the first failure."""
```